**Making a timed-out refresh impossible to resend**

If an answer is awaited for 10 seconds but a repeat is permitted only in the first 4, a request that timed out has always missed its chance to be repeated. Anthropic's Python sample for Linked billing refreshes (Claude Platform OAuth beta) uses that arithmetic, and 4 seconds also leaves the repeat time to reach `auth.claude.com` within the 30 seconds allowed for a replaced token.

```python
REFRESH_MARGIN_SECONDS = 600
REQUEST_TIMEOUT = httpx2.Timeout(10, connect=2)
SECOND_REQUEST_DEADLINE_SECONDS = 4
```

Connecting gets 2 seconds. The 600-second margin means each customer's refresh function must run at intervals shorter than 10 minutes.